**`mcp_oauth` credentials: how a replaced secret is logged**

An `mcp_oauth` credential in Claude Tag has its own pattern in the Activity Feed when a sign-in replaces its secret. The feed shows two changes for that sign-in: one credential was created, and another credential was deleted. This differs from a sign-in for an `oauth2_authorization_code` credential, which the feed records as `ccr_agent_proxy_credential_rotated` with the credential's `id` kept. The Claude Tag API is in beta, and access is limited to Claude Enterprise organizations.